**Planning memo: adding streaming to five backend services that call 5-series Claude models**

Our Go, Java, C#, PHP and Rust services all call the Claude Messages API through Anthropic SDKs. Each owner should answer three questions before writing code.

**Does the model support streaming?** Among 5-series models, it works with `claude-fable-5-2`, `claude-fable-5-1`, `claude-fable-5`, `claude-mythos-5-2`, `claude-mythos-5-1`, `claude-mythos-5`, `claude-opus-5-6`, `claude-opus-5-5`, `claude-opus-5`, `claude-sonnet-5-6`, `claude-sonnet-5-5`, `claude-sonnet-5` and `claude-haiku-5-5`. It works with `claude-mythos-preview` too.

**When is the text needed?** A service that forwards text to a screen should process it as it arrives. A service that stores or parses only the finished answer can let the SDK stream internally and collect one complete `Message`. Our Python prototype illustrates the split: it loops over `stream.text_stream` for the first case and calls `stream.get_final_message()` for the second.

**What are the names in your language?** The prototype's `.stream()` call has another name in each of our five SDKs, and so does the helper that accumulates events into the `Message`.

- The Go service opens the stream with `.NewStreaming()` and builds the result with `message.Accumulate()`.
- In Java, `.createStreaming()` is paired with `MessageAccumulator`.
- C# code calls `.CreateStreaming()` and finishes with `.Aggregate()`.
- PHP starts from `->createStream()` and, like Java, relies on `MessageAccumulator`.
- For Rust, the pair is `.create_stream()` and `.accumulate()`.

Please reply with your service's model ID, its consumption pattern, and the pair of names it will use.